**Odd one: my Workload Identity Federation exchange succeeds and I get an `sk-ant-oat01-` token back, but the Claude API endpoint I call next answers 403. Should I be debugging my JWT?**

Look at the scope instead. A rejected JWT would have failed earlier, with a 401 from `POST /v1/oauth/token`. When the exchange works and a later Claude API request returns 403, the minted token's scope does not grant access to that endpoint.

The scope comes from the federation rule that your JWT matched. Inspect that rule's `oauth_scope` setting and check whether it covers the endpoint you are calling. The token exchange response also includes a `scope` field, which reports the OAuth scope that the matched rule granted.